# Code review: a TypeScript approval callback for the browser toolset

The change under review adds a `confirm` function to an agent built on the beta browser toolset in the Anthropic TypeScript SDK. The SDK passes `confirm` a `BetaConfirmContext` before a call runs. `askUser()` is the team's own prompt function.

```typescript
import type { BetaConfirmContext } from "@anthropic-ai/sdk/helpers/beta/toolsets";

const granted = new Set<string>();

const confirm = async (ctx: BetaConfirmContext): Promise<boolean> => {
  if (granted.has(ctx.member)) return true;
  const ok = await askUser(`Allow on ${ctx.tabURL}? ${JSON.stringify(ctx.input)}`);
  if (ok) granted.add(ctx.member);
  return ok;
};
```

**Signature: fine.** An async function returning `Promise<boolean>` works. Resolving to `true` runs the call, and `false` refuses it.

**Prompt: incomplete and unescaped.** The person needs the member name along with the URL and the input. Both the URL and the input may contain text that came from the page, so escape whatever falls outside printable ASCII:

```typescript
const shown = (value: unknown): string =>
  JSON.stringify(value, null, 2).replace(
    /[^\n\x20-\x7e]/g,
    (match) => `\\u${match.charCodeAt(0).toString(16).padStart(4, "0")}`
  );
```

**Approval key: too broad.** One yes for `javascript_exec` currently approves any later script on any site. Combine the member name, the page URL, and the escaped input into the key, so that a yes covers that input on that page alone.

**Missing URL: unhandled.** `ctx.tabURL` can be `undefined`. In that case, or when `URL.parse(page)?.protocol` for the tab's URL `page` is neither `"http:"` nor `"https:"`, no web origin exists. Ask on every call and store nothing.

**Which members to ask about.** The recommended pattern returns `true` at once for members other than `javascript_exec` and `file_upload`. This version asks about all of them once.

**A limit that remains after the fixes.** The person approves the page as of the most recent state report. It may differ by the time the call executes.